One request produces one model turn, and the calling application decides what happens next. For a long time that arrangement was enough for single-turn work such as summarizing a document, classifying a support ticket or rewriting a block of text. It dates from 2023, when developers first got access to Claude: they sent prompts, received completions, and built their own harness and infrastructure. Anthropic sums up that intentionally simple design as "tokens in, tokens out" and says this contract of the Claude API stayed the same even as the API grew richer.